A canceled connector review request needs a new request from you, made at the right time. In sign-up from your connector, the beta feature where Claude offers **Continue with Claude** to people who add your connector, a change to the OAuth app that starts an app review cancels the open connector request. Wait until the app's review ends, and then request the connector review again.